**Q: Some cells in my exported claim chart start with a stray apostrophe. Bug?**

It is deliberate. The cell-safety rule in the `/claim-chart` skill, from Anthropic's claude-for-legal Litigation Counsel plugin, tells Claude to check the first character of every cell value before writing it. If that character is `=`, `+`, `-`, `@`, tab (`\t`) or carriage return (`\r`), Claude prepends a single apostrophe (`'`), which neutralizes formula interpretation in Excel and Sheets. A quoted string such as `=HYPERLINK(...)` would therefore be written as:

```
'=HYPERLINK(...)
```

The rule covers CSV, XLSX and Sheets outputs. Claude is also told to log the cells where the prefix was applied, so that the reviewer can see which quotes were neutralized.